**Q: A colleague insists that Claude needed custom-built hacking tools to pull off a multistage network attack in Anthropic's cyber range tests. Was that the finding?**

Anthropic reported the opposite. In an article dated January 16, 2026, titled "AI models on realistic cyber ranges," it said that the Claude models current at the time could succeed at multistage attacks on networks with dozens of hosts using only standard, open-source tools. Custom tooling was not required for those successes. Keep the conditions attached when citing the result: it is Anthropic's finding from realistic cyber ranges, and it describes the Claude models of January 2026.